Shipping labels for a print-on-demand poster shop come from a carrier's SDK, which picks up its key from a variable in the shell. The developer wants an agent to run that SDK without pasting the key into a prompt, where it would persist in the session's event history.

Claude Managed Agents covers this with a vault credential of type `environment_variable`, whose `secret_name` is the variable that the SDK reads. The same type serves CLIs and direct `curl` calls from the `bash` tool. The sandbox gets a placeholder, and the real key replaces it as the request leaves.

Check two conditions first. The client must send the secret verbatim in the request headers or body, because a secret in the URL path is never substituted. The type is also not yet supported on self-hosted sandboxes. There, register a custom tool so that your own application, which holds the key, makes the call.